In 2024 the journal Cell published "Problem choice and decision trees in science and engineering" by Fischbach & Walsh. That paper is the stated foundation for a conversational framework meant to help scientists select research problems systematically. The framework is packaged as the scientific-problem-selection skill, one part of the bio-research plugin in Anthropic's GitHub repository anthropics/knowledge-work-plugins.